**Isn't the Claude Messages API text-only? I need it to look at product screenshots.**

*I was about to write descriptions of each picture by hand and paste those in.*

There's no need for that. Claude can read both text and images in a Messages API request, a capability called vision. An image travels as an `image` block in a `user` message's `content` array, next to a `text` block with your question.

The block's `source` takes either of two types: `base64`, where the request carries the encoded image data, or `url`, where it points to the image's address. Four media types are supported:

* `image/jpeg`
* `image/png`
* `image/gif`
* `image/webp`

PNG screenshots are covered, and so are JPEG, GIF, and WebP files.